**Will Claude Console organizations appear in the Compliance API organization list?**

*I've always thought of the Compliance API as a claude.ai thing. We also have a Console organization for API work.*

They appear if your Compliance Access Key covers them. `GET /v1/compliance/organizations` returns every organization the key covers, whether claude.ai or Claude Console. Records arrive in a `data` array sorted by `created_at` ascending, and the endpoint takes `limit` and `page` query parameters. Each record has `uuid`, `name`, `created_at`, and `organization_type`. A Console organization looks like this:

```json
{
  "uuid": "5a1b2c3d-4e5f-6789-abcd-ef0123456789",
  "name": "Acme API",
  "created_at": "2025-07-15T14:30:00Z",
  "organization_type": "claude_platform"
}
```

The value `claude_platform` is what marks it as Claude Console. The call needs the `read:compliance_org_data` scope.